Jonas develops a chat-style transcript viewer for a legal services team. He needs to pick out the messages that users sent to an agent and sort them by time, but he doesn't yet know what such a record looks like.

His data comes from the beta Stream Events endpoint for Claude Managed Agents sessions on Amazon Bedrock. In Anthropic's example 200 response, a user message event is marked by `"type": "user.message"` and carries four other fields:

- `id`, the event ID, which in the example begins with `sevt_` (`sevt_011CZkZGPp1iBcp4kaQSihUm`)
- `content`, the message itself
- `sent_by`, the sender
- `processed_at`, a timestamp such as `2026-03-15T10:00:00Z`

The stream carries many other event types too, so Jonas filters on `type` equal to `user.message` and then orders the matching events by `processed_at`.